A logistics team copies a shipment definition straight out of its OpenAPI spec and sends it to the Claude API so that Claude's replies match the existing backend. The request fails with a 400 error.

Structured outputs, the Claude Platform feature that makes a response follow a JSON schema, accept a plain JSON schema taken from an OpenAPI spec, but it needs cleaning first. JSON Schema features that the API doesn't support return a 400 error, so the team has to remove them before sending. Keywords that aren't part of JSON Schema at all should be stripped too, and OpenAPI's `nullable` is one of those. Every object also needs `additionalProperties` set to `false`. Once those edits are done, the cleaned schema goes in `output_config.format`, with `type` set to `"json_schema"` and the schema under `schema`.